**Q: Session events in the Claude API beta stream from `/events/stream`. For a single thread I just use `/threads/{thread_id}/events/stream`, right?**

Not quite. The streaming path for a session thread ends in `/stream` directly after the thread ID, with no `/events` segment. Only the endpoint that lists a thread's events ends in `/events`:

```http
GET /v1/sessions/{session_id}/threads/{thread_id}/events   # List Session Thread Events
GET /v1/sessions/{session_id}/threads/{thread_id}/stream   # Stream Session Thread Events
```

The session-level streaming endpoint is shaped differently:

```http
GET /v1/sessions/{session_id}/events/stream                # Stream Events
```

Code that builds both URLs from one template has to account for this difference: `/events/stream` for the session, `/stream` for one of its threads. All three requests use `GET`.